**Running a Claude Code skill in a subagent**

Reference material in a Claude Code skill runs inline, next to your conversation context. A skill can instead be given a subagent context of its own, as in a deployment skill that tests, builds and pushes an application. You request this in the frontmatter, the YAML block between `---` markers at the top of `SKILL.md`, by setting the `context` field to `fork`.

```yaml
---
description: Deploy the application to production
context: fork
---
```